# Help desk guide: "Claude says my message was blocked by policy"

A blocked-by-policy message means that Inference hooks are active and that the organization's AI security server returned a `deny` verdict. Inference hooks are a Claude Enterprise feature that sends governed prompts to that server for approval before the model runs. Help desk staff can work through the ticket as follows.

**Read the message in two parts.** The first part is the reason that the security server gave for this one request, in the verdict's `deny_reason` field. The second is a standing message written by administrators, such as a contact or a place to request an exception. Where administrators have written none, a built-in default tells the user to contact them.

**Look up the denial.** Every denial is recorded in the organization's Activity Feed.

**Skip the device checks.** The hook executes on Anthropic's servers, after the request has left the client and before the model sees it. Nothing was installed on the user's machine, and the same check covers every governed request across all Claude products in the organization.

**Expect the message to remain visible.** On claude.ai, a blocked message stays in the conversation. The Claude product stores prompts and responses under its own data retention rules, with hooks on or off. The hooks system itself holds no copy of that content. It keeps the hook configuration and activity metadata such as verdicts, timestamps and request identifiers.

**Send configuration requests to the right role.** Changing how hooks are set up takes the `organization:manage` permission in claude.ai. Only the Owner and Primary owner roles hold it, so a request of that kind goes to someone in one of those two roles.